# Troubleshooting: Claude Tag refuses a direct message

**Symptom.** A person sends Claude a one-to-one direct message (DM) in Slack through Claude Tag, and the reply begins:

> Your Claude account is connected, but it doesn't have access in this organization yet

**Cause.** The account link succeeded, but the person's seat does not qualify for DMs. A one-to-one DM runs on the sender's own claude.ai account, so that account must hold one of these:

- a seat that includes Claude Code, or
- on the Enterprise plan only, Cowork access on a **Standard** seat or on a usage-based **Chat** seat.

Channels follow a different rule. An `@Claude` mention in a channel doesn't depend on the sender's seat, which is why the same person may get answers in a channel while the DM fails.

**Fix.** An admin opens the **Members** page at `claude.ai/admin-settings/members` and assigns a qualifying seat. The person then mentions Claude in the same DM thread. An ordinary reply in place of the notice confirms the change.

**Messages that look similar.** Session start errors are a separate family. They appear before any work begins; some are transient and clear on retry, and the rest point to capacity or environment configuration. Two of them are easy to mistake for the seat notice:

| Message | Meaning |
| - | - |
| "You don't have permission to start a session here." | A permission check refused to start the session. If Claude knows which check failed, the message names it. |
| "Claude is having trouble starting sessions right now. Try again in a minute." | The service that runs sessions is briefly unavailable, so retry. |